`summary.narrative` is an optional markdown string in the hillclimb `state.json`, the adapter-to-renderer file of Claude Platform's eval report tooling. It holds a running executive summary authored by the model, rewritten after every round and finalized as a 4-part summary. Beside it, the optional `summary.best_variant` contains a variant id.

```ts
summary?: {
  narrative?:    string,  // markdown
  best_variant?: string,  // variant id
}
```